An intern ran the setup command one folder too high and now has a record of resource IDs in the wrong place. She is working with the self-hosted sandbox demos in anthropics/claude-quickstarts, where `ant apply` writes those IDs to `claude-lock.json` and the scripts only read the copy beside them.

The runbook says to move that `claude-lock.json` into the demo directory, with one condition: its keys must read `./agents/...`. If they do, the move is enough.

If the keys carry a longer path, moving the file won't do. In that case she archives those resources from the directory where the lockfile was created:

```
ant apply --prune
```

Then she changes to the demo directory and applies again:

```
ant apply .
```

That run records the new IDs in `./claude-lock.json`, next to `start.sh`, where the scripts look for them.